**Q: I spotted something unclear in the docs for Anthropic's Ruby gem. I assume the way to fix it is to edit a file in the anthropic-sdk-ruby repo and send a pull request?**

That is not the route the project asks for. The documentation for the Anthropic SDK for Ruby lives on the web at platform.claude.com/docs/en/api/sdks/ruby, and the CONTRIBUTING.md file in the GitHub repository anthropics/anthropic-sdk-ruby says to suggest changes to it by opening an issue. The repository's README points to the same address as the home of the full documentation. So read the page there, and if you want it changed, open an issue with your suggestion.